A chat application often has two needs at once: sending text chunks to users as Claude generates them, and keeping the whole message afterward to store in a database or process further. The Claude Python SDK covers both in one `with` block, shown here with an existing `client`, `model` name and `messages` list.

```python
with client.messages.stream(
    model=model,
    max_tokens=1000,
    messages=messages
) as stream:
    for text in stream.text_stream:
        # Send each chunk to your client
        pass

    # Get the complete message for database storage
    final_message = stream.get_final_message()
```

After the loop and still within the block, the complete message object comes from `stream.get_final_message()`.